**A colleague told me to register a second issuer just for our bootstrap rule. Isn't that redundant?**

It's sensible advice. In Claude Platform's Workload Identity Federation (WIF), an issuer (`fdis_...`) is a registered OIDC identity provider, and its editability depends on the rules that use it. Once an issuer backs a rule whose `oauth_scope` is anything besides `workspace:developer` or `workspace:inference`, such as `org:admin` or `workspace:manage_tunnels`, an OAuth caller can no longer update that issuer through the Admin API.

So if your bootstrap rule, the one that lets a workload manage WIF, carries `org:admin` and shares an issuer with everyday rules, your automation can't update that issuer. A dedicated issuer for the bootstrap rule leaves the ones behind workspace-scoped rules updatable by API.